**`readOnly: true` on the Fusion connector**

`readOnly: true` is a script setting that the Fusion connector enforces server-side, and the CAD adapter reference in the Claude for Manufacturing plugin says to use it on every inspection call, such as listing bodies, reading parameters or reading a toolpath. The connector has no read command for parameters, regeneration health or physical properties, so each of those is such a script. The parametric check reads `userParameters` and what drives each feature, while mass, volume and bounding box come from the body's `physicalProperties`.